A consultant takes on a client whose old software is written in an unusual language and has no build files at all. She doubts that a visual overview can be drawn for it, especially before any analysis has been done.

It can, because the live progress pane in Claude Code's code-modernization plugin (early access) reads no programming language itself. Once `/code-modernization:modernize-map` has run, the pane's map comes from `topology.json`. Until then the map is read off the legacy tree. Where there are build files (Maven, Gradle, npm, .NET projects, Go, Cargo, Python packages, Composer and more), each build module gets a tile. A tree without build files, like her client's, gets one tile per source file, and a tree too big for that gets one per directory.